Marta writes grant applications and has started drafting long prompts in Claude Code. She added `"spellcheck": { "enabled": true }` to `~/.claude/settings.json`, typed "recieve" followed by a space, and saw no mark under it.

Claude Code's spell checking, which underlines misspelled words in the prompt input, has no word list of its own. It depends on an external program: aspell, hunspell, or ispell. When it can't keep that checker running, it underlines nothing. Three situations lead there:

- No checker is installed, or the one named in the `checker` field is missing.
- The checker fails twice in a row.
- The checker takes more than 15 seconds to answer, three times.

Marta has never installed any of the three programs, so the first case is hers. She installs aspell and runs `aspell --version` to confirm that it is on her `PATH`.